A robotics club keeps several Claude add-ons in one GitHub repository, and Elena, its secretary, has been downloading them and emailing files around. She would like members to pick from the whole collection inside Claude.

The add-ons are plugins (packages of skills, MCP connectors, commands and agents), and a Git repository that contains plugins is a plugin marketplace. Each member opens claude.ai/customize/plugins, selects **Add > Add marketplace**, and enters the repository URL in this form:

```
https://github.com/your-org/your-plugins
```

For GitHub, the `owner/repo` shorthand also works. The marketplace's plugins then appear alongside the others on the page.

The automated validation and security scan that Anthropic gives directory plugins don't cover plugins added from a marketplace URL, so members should add only marketplaces they trust. On Team and Enterprise plans, an Owner controls whether members can add their own.